"Reduce time to first value by 50%" states an outcome, whereas "build onboarding wizard" names only an output, and the first kind is what belongs under Goals in a product requirements document (PRD). The recommended number is 3-5, each specific, measurable and able to answer "How will we know this succeeded?", with user goals distinguished from business goals. This guidance and its example come from write-spec, a skill in Anthropic's product-management plugin.